**A customer says they submitted their zero data retention application. Can I flip it on for them today?**

Not on the strength of the application alone. If you run a platform on Claude Platform and an end customer has applied for zero data retention (ZDR), first confirm that the customer's data retention exemption shows `active`. Only after that check should you give them ZDR. Applying and holding an active exemption are different things, and linking a user profile in Anthropic's Verification Portal doesn't approve anything either. ZDR comes with its own conditions and its own status field, so check the exemption itself.